Picking which model performs web searches in Claude Code, and which model writes the summary of what the searches found, became possible on December 16, 2026. One setting covers both jobs. Claude Code 2.1.349 introduced it as an environment variable named `CLAUDE_CODE_WEB_SEARCH_MODEL`, so that is the variable to set when you want a particular model on searches.